Luis is configuring Claude Code on Amazon Bedrock for a mapping project hosted in an AWS GovCloud region. He copied the model name `us.anthropic.claude-sonnet-4-6` from a friend's setup and wonders whether the first few letters matter.

They do. In Amazon Bedrock model IDs used with Claude Code, `us.` is a cross-region inference profile prefix, and it has to suit the environment. In AWS GovCloud regions the prefix to use is `us-gov.`, so Luis replaces `us.` with `us-gov.` in the IDs he assigns to variables such as `ANTHROPIC_DEFAULT_SONNET_MODEL`.

Teams outside GovCloud should check the value as well. Anyone who uses a different region prefix, or who uses application inference profiles, adjusts the ID accordingly instead of copying a `us.` example unchanged. His friend's version looked like this:

```bash
export ANTHROPIC_DEFAULT_SONNET_MODEL='us.anthropic.claude-sonnet-4-6'
```